`brand-review`, a skill in the Marketing plugin of Anthropic's anthropics/knowledge-work-plugins repository, evaluates content on four dimensions when brand guidelines are configured. They are Voice and Tone, Terminology and Language, Messaging Pillars, and Style Guide Compliance. The skill directs Claude to test the content against each one. When no guidelines are available, a generic review takes the place of these four dimensions.